A user clicks "stop" just as a thread in a dynamic workflow run asks permission to use a tool. The application interrupts the Claude Managed Agents (beta) session, yet the permission request might remain open, waiting for the client's reply. If the tool should not run, the application denies the confirmation, which cancels that call. Any other waiting calls from the run's threads need an answer as well, one for each call, since `user.interrupt` does not necessarily clear them.